Working in a large monorepo, Dmitri always opens his terminal in `packages/billing` and starts Claude Code from there. The repository's ordinary skills are available, but a plugin that a colleague committed to `.claude/skills/` at the top of the repository is missing.

Claude Code reads plugins from the `.claude/skills/` of the session's primary working directory. For plain skills and commands it searches parent directories, but for plugins it doesn't. A plugin at the repository root therefore doesn't load when the session starts in a subdirectory, which explains why Dmitri sees the skills but not the plugin.

He has two options. He can launch Claude Code from the repository root, or, on Claude Code v2.1.246 or later, move the running session there with `/cd`. In both cases the plugin also needs the workspace trust dialog accepted for that folder.